**`An npm plugin source must name a registry package` (Claude Code)**

This sentence appears in a Claude Code error when a plugin fails to install, update, or load and its marketplace entry uses an `npm` source. A marketplace is a catalog that Claude Code installs plugins from. Claude Code inspects the entry's `package` value before it downloads anything, and this error means it refused that value. The text identifies the rejected value and explains why, as in this opening line:

```text
"github:acme/formatter" was not installed: it is not an http or https link.
```